Prettier and ESLint each have an entry for JavaScript/TypeScript projects in the claude-automation-recommender skill of the claude-code-setup plugin. If the skill finds `.prettierrc`, `.prettierrc.json` or `prettier.config.js`, it recommends a Claude Code PostToolUse hook on Edit/Write that auto-formats code. If it finds `.eslintrc`, `.eslintrc.json` or `eslint.config.js`, it recommends a PostToolUse hook on Edit/Write that auto-fixes lint errors. A hook here is a command that runs automatically on a Claude Code event.